**Sizing a superiority trial measured by a success rate**

When a superiority trial's primary endpoint is a proportion, such as the share of participants achieving treatment success, the calculation needs one expected proportion per group. The control group's value comes first, as `--p1`, and the treatment group's comes second, as `--p2`. With 60% success in control and 75% in treatment, those would be 0.60 and 0.75. The clinical-trial-protocol skill of the anthropics/life-sciences repository passes them to `scripts/sample_size_calculator.py` with `--type binary`.

```bash
python scripts/sample_size_calculator.py \
  --type binary \
  --p1 [control proportion] \
  --p2 [treatment proportion] \
  --alpha [user provided or 0.05] \
  --power [user provided or 0.80] \
  --dropout [user provided or 0.15] \
  --design superiority \
  --output waypoints/02_sample_size_calculation.json
```